A user asks a question while a long asynchronous Claude Fable 5 agent is still in its loop, and the answer has to reach them word for word without the agent ending its turn. The same need comes up when the agent has finished a code snippet or a draft message, or has exact figures to report about its progress. The way to cover these cases is to give the agent a send-to-user tool.